**If our build takes twenty minutes before the step that calls Claude, can the job still get a GitHub OIDC token that late?**

Yes. Two lifetimes are involved when a GitHub Actions job authenticates to the Claude API through Workload Identity Federation (WIF), which exchanges GitHub's identity token for an Anthropic access token. Each identity token that GitHub issues expires roughly 5 minutes after issuance. The endpoint that hands them out, exposed to the job as `ACTIONS_ID_TOKEN_REQUEST_URL`, stays valid for the entire job.

A token fetched before your twenty-minute build would therefore have expired by the time the build ends, while a request made after the build returns a fresh one. Place the fetch step after the build, close to the script that calls Claude, or run it again at that point.